**How the tool runner handles computer calls after a failure**

The tool runner in the Claude Python and TypeScript SDKs skips a turn's remaining computer calls once one computer call has failed. With the beta computer toolset, each skipped call receives this answer:

```
Not executed: an earlier computer action in this turn failed.
```

Skipped browser toolset calls get a different text. If you run your own loop in place of the tool runner, reply to the skipped computer calls with exactly the string above.